**Preflight checklist for a new Claude Enterprise Analytics API client**

Run through these items before connecting a reporting tool to your Claude Enterprise organization's engagement, adoption and cost data.

1. **Use the right key.** The API takes an Analytics API key, which is an Enterprise Admin API key that has the `read:analytics` scope and that the primary owner creates in claude.ai. A Console Admin API key (`sk-ant-admin01-...`) cannot call it.

2. **Set the version header in one shared place.** Each request needs `anthropic-version`, so add it to the client's default headers instead of to individual calls.

3. **Test how your HTTP library serializes lists.** A parameter with several values is written with brackets and repeated for every value. Selecting both chat and Claude Code should produce this:

   ```
   products[]=chat&products[]=claude_code
   ```

4. **Find out who else is calling.** The default allowance is 60 requests per minute, pooled across every endpoint of this API and enforced on the organization as a whole. If a finance job already sends 45 requests in a given minute, your tool has 15 left in that minute, even with its own key. Stagger schedules, or talk to your Anthropic account team about changing the limit if 60 is too few.

5. **Ask how engineers reach Claude Code.** Activity from Claude Code used through Amazon Bedrock isn't returned by this API. If some teams work that way, label your Claude Code figures as excluding that usage so that readers don't take the gap for low adoption.